**Two pull requests for one old client**

A community radio station's playlist tool reaches the Claude API through an aging client that uses TLS 1.2 without P-384. A volunteer has two patches ready. One enables P-384 and stays on TLS 1.2, and the other enables TLS 1.3.

The client needs one of them because of a change announced on December 18, 2026: the TLS certificates for the Claude API, Claude Console, and claude.ai were changing to P-384 keys. Clients and proxies on TLS 1.2 without P-384 were told to enable either option now.

Anthropic marked TLS 1.3 as the recommended one and stated that the Claude API will require TLS 1.3 in the future. The P-384 patch handles the certificate change but leaves the client on TLS 1.2, so the volunteer merges the TLS 1.3 patch.